**My company restricts some claude.ai connectors, and now Claude Code asks me to approve certain tools from them every single time. What changed?**

Claude Code 2.1.341, from December 9, 2026, changed how it handles claude.ai connectors that your organization limits. In those connectors, any tool that has no setting of its own began asking before every use. So two conditions produce the repeated prompt: your organization limits the connector, and the specific tool lacks its own setting. Seeing the question on each call is the intended behavior for those tools rather than a sign that your earlier answer was lost.